**I'm typing `product_surface` from the Compliance API's remote sessions list as a strict enum that throws on unknowns. Which values exist?**

On sessions from `GET /v1/compliance/apps/sessions/remote`, `product_surface` names the Claude product that the session was created from. The current values are:

- `cowork_remote`: Cowork started on claude.ai web or mobile
- `claude_tag`: Claude Tag sessions started in Slack
- `claude_in_slack_legacy`: the earlier Claude in Slack app
- `claude_projects`: a project whose `is_coordinated` is true

Don't throw on unknowns. More values will appear as other surfaces launch, so treat an unrecognized value as an unclassified surface. Allow null too: it appears for sessions created before the field was recorded, for surfaces that do not stamp it, and for unrecognized tag values.